To compare work done with Claude Code against work done without it, a team can look at pull requests merged and at lines of code committed to its repositories, each split by whether Claude Code assisted. To see adoption patterns across the team, it can look at per-user contribution data. All three come from a GitHub integration in Claude Code contribution metrics, which Anthropic introduced on January 29, 2026.